**One activity per control, or per call?**

*A Compliance API Security posture response lists many controls. How many activities does this request generate?*

```bash
curl --fail-with-body -sS \
  "https://api.anthropic.com/v1/compliance/organizations/91012d09-e48b-438e-a489-1bebfd8fa6f9/security_posture" \
  -H "x-api-key: $ANTHROPIC_COMPLIANCE_ACCESS_KEY" \
  -H "anthropic-version: 2026-10-21"
```

Just one: a single `compliance_api_accessed` activity for the request. This holds for a key for the parent organization and for a key for a single organization on Claude Enterprise. The request also has to pass three checks, on the key, its scope (`read:compliance_org_data` or `read:org_audit`) and the `anthropic-version` header, and it must carry no query parameter. Your command sends a version and has no query parameter, so with a valid key of either kind and one of those scopes, it records one activity.